**Q: I'm reading through Anthropic's Small Business plugin and found `document-format.md`. Does it decide the format of everything the plugin produces?**

No, its scope is narrower than that. The file `small-business/shared/document-format.md`, in the GitHub repository anthropics/knowledge-work-plugins, sets a plugin-wide document format preference only for skills that hand the business owner a document meant to leave the conversation. A proposal, a job post and a hiring packet are the examples it gives.

Dashboards, call sheets and anything else that is read once and acted on inside chat fall outside it. Those outputs stay under the delivery rule in `shared/artifact-style.md`, and the document format file does not change them.